**All I want is a "thinking…" indicator in my Managed Agents app. Can the stream give me that?**

It can. Open the Claude Managed Agents (beta) stream with `agent.thinking` as an `event_deltas[]` value. When a thinking block starts, you receive an `event_start` for it, which is your cue to show the indicator.

Nothing incremental comes after that: unlike `agent.message` previews, a thinking preview has no `event_delta` events. The preview concludes with the buffered `agent.thinking` event, which is a progress signal and holds no thinking content. An indicator is therefore what this option supports, and displaying the reasoning text is not. Also close any preview still open on `span.model_request_end`, since the buffered event might never arrive if the turn errors or is interrupted.